Each morning a recruiter may want one page showing which decisions are waiting, which candidates are new or have gone quiet, which scorecards were begun but not submitted, and a single status word per req, meaning per job requisition. The Greenhouse plugin in the Claude marketplace assembles that page from Greenhouse applications and scorecards through its daily-brief skill.